Halfway through a long refactoring run, a user of Kofi's coding tool realizes the agent is reworking the wrong module. Claude has not asked anything, so no prompt is on screen, and the user's only recourse so far has been to close the terminal window.

Streaming input in the Claude Agent SDK is the feature for this. It is the choice when an application needs to interrupt the agent mid-task, either by sending a cancel signal or by changing direction while Claude is working.

The `canUseTool` callback and the `AskUserQuestion` tool don't match Kofi's case, because they come into play when Claude needs approval for a tool call or poses a clarifying question. Here the user is the one who wants to speak first. With streaming input, Kofi can offer a stop control and let the user redirect Claude to the right module.